A bootcamp student building a tracker from a written spec opens it on a very wide monitor. The content stretches edge to edge on stark white, and nothing shows which menu entry is current. The spec is `prompts/canopy/BUILD_PLAN.md`, the plan for the JIRA-like Canopy app in Anthropic's archived anthropics/riv2025-long-horizon-coding-agent-demo repository, and it gives values for each problem.

The main content area fills the remaining space, but its content has a maximum width of 1400px and is centered on large screens. Padding is 24px, the background is a warm off-white (#FAF9F6), and the area scrolls independently. The active sidebar item gets a background in the accent color #D4A373 at 20% opacity. The plan's stated aim is a professional interface with a distinctive forest-inspired palette that avoids typical AI-generated aesthetics.